# Code review: a Python cleanup script for a Claude Tag Bundle

The script under review uses the Claude Tag API (beta, Claude Enterprise organizations only) through the Python SDK. Its author wants to retire a Bundle, a named set of access with optional instructions for Claude, from one Slack channel.

```python
client = anthropic.Anthropic()

bundle = client.beta.organization.claude_tag.bundles.update(
    "capp_011CZkZjLP1cWxj5EtMmdgbq",
    instructions="",
)

deleted_target = client.beta.organization.claude_tag.bundles.targets.delete(
    "btgt_011CZkZpBv9yQd6wKhAr8MnU1CZkZwPd5fSj8tMxUr3ZcH",
    bundle_id="capp_011CZkZjLP1cWxj5EtMmdgbq",
)

print(deleted_target.bundle_target_id)
```

**On the `update` call.** The mechanics are right: an empty string is how a Bundle's instructions are cleared, and the same method with non-empty text replaces them, provided the text meets the rules for Bundle instructions. The scope is the problem. Instructions aren't kept per channel. All channels and workspaces with this Bundle attached share one text, so this call blanks it for every one of them. It also leaves the channel's own instructions alone, because those are separate. For a single-channel cleanup, remove this call.

**On the `delete` call.** The arguments are correct. A detach identifies the Bundle target, meaning the individual attachment, by its `btgt_` ID and passes the Bundle's `capp_` ID in `bundle_id`. Instead of hard-coding the target ID, get it by checking where the Bundle is attached, which also shows the other attachments.

**On the printed value.** `deleted_target.bundle_target_id` echoes the ID of the removed target. The response repeats that value in `id` and has the type `bundle_target_deleted`, which confirms the deletion.